**Leftover CA Secrets in a cluster after an MCP tunnel CA replacement**

A repeated step can leave an extra, unused Secret behind when you replace your own certificate authority (CA) on a Helm install of a Claude Enterprise MCP tunnel. That extra Secret and the old CA's Secret, whose name is in your records, are the ones to remove, in every cluster, as the closing step after the old CA is revoked. Two Secrets must survive the cleanup: the one called `mcp-tunnel`, and whichever one the Helm value `certificates.caSecret` currently names.